# Worked Example: Deadlines and the Low-Commitment Options

Suppose an in-house lawyer receives a payment demand that sets a deadline on a Friday, and runs it through the `/demand-received` skill from the litigation-legal plugin in Anthropic's claude-for-legal repository.

**Sorting the dates.** The skill separates three kinds of deadline. The Friday is the sender's stated deadline, which is noted but does not bind the recipient. The internal decision deadline is often the stated date minus 5 business days, leaving time to draft and approve; with no holidays in between, that is the previous Friday. Legal deadlines, such as statutes of limitations, contractual cure periods and procedural requirements, form the third kind, and Claude is told to flag tight ones and calendar them.

**If the facts are still unclear.** Option B, a holding letter, applies when counsel needs time to investigate without conceding anything or triggering the sender's deadline math. A short acknowledgment draft is the next step. It settles nothing, but it buys 2-4 weeks.

**If the demand looks frivolous.** Option D, ignore + preserve, applies to a frivolous demand or one whose deadline creates no legal prejudice. The skill cautions that silence can be used against the recipient in some contexts, naming account stated as an example, and that a legal hold is still required. Counsel issues one with `/legal-hold --issue` if none is in place, logs the demand and moves on.

**Closing the file.** Whichever option is chosen, the triage's immediate-actions checklist tracks five items: legal hold issued, matter created in the log, counsel assigned, insurance tendered, and escalation to the GC, CFO or business lead. When no hold exists, it points to:

```
/legal-hold [slug] --issue
```